An operations engineer at an online school wants to run one command against each of the school's tutoring agents. His current approach lists them, strips the output by hand to get identifiers, and cuts it short with `head` during tests.

Anthropic's `ant` CLI covers both jobs with flags. On a list endpoint, such as the one for Claude Managed Agents (beta) agents, `--transform id -r` emits one bare ID per line, which composes with `xargs`. The flag `--max-items N` bounds the result set, so `head` is unnecessary:

```sh
ant beta:agents list --transform id -r --max-items 5 \
  | xargs -n 1 ant beta:agents retrieve --agent-id
```

List endpoints in `ant` paginate automatically. `--max-items` caps the total number of results, whereas `--limit` only sets the server page size and leaves the total uncapped.